**Claude Fable 5.1 with threshold compaction on Azure-hosted Foundry: yes or no?**

No, it isn't listed. Microsoft Foundry (hosted on Azure) lists no Claude Fable model and no Claude Mythos model for threshold compaction, the beta feature that summarizes older context when a conversation reaches a token threshold. Its list is limited to certain Opus and Sonnet models plus Claude Haiku 5.5. The other variant, Microsoft Foundry (hosted on Anthropic), does list both families through the Messages API in beta: Claude Fable 5.2, 5.1 and 5, and Claude Mythos 5.2, 5.1 and 5.